Consider an app whose users pick the fields they want extracted, so the program builds a new JSON schema at runtime for each job. No class in the codebase describes that shape. Claude's structured outputs, which make the response conform to a supplied schema, can still be used: put the generated schema in the request as plain JSON. This is called sending a raw JSON schema, and it applies equally to schemas read from files or copied out of OpenAPI specs.